Nobody touched the code of a campground's reservation assistant, yet campers mid-chat now get no answers and new chats fail to open. The one recent change was a colleague tidying the workspace's list of permitted processing regions.

That explains both symptoms. The assistant is an agent in Claude Managed Agents (beta) whose `model` object has an `inference_geo` pin. The API checks the pin against the workspace's `allowed_inference_geos` list when the pin is set, when a session is created from the agent, and on every turn of that session.

Once the list stops allowing the pinned value, new sessions can't be created from the agent and running sessions refuse further turns. Having been allowed when it was set doesn't exempt a pin, because workspaces rely on these checks for compliance and data residency. The developer should compare the agent's pin with the current list.